The funding-digest skill in the partner-built S&P Global plugin (anthropics/financial-services) explains that S&P Global's identifier system resolves company names to legal entities. According to the skill, this resolution works well for most companies but has known failure modes that cause empty results. It therefore sets a group of entity-resolution rules, to be applied throughout the workflow of building the funding slide, so that silent data loss is avoided.